**What does Lovable actually do? I came across the name among Anthropic's customer stories and haven't used it.**

Lovable is a software startup based in EMEA (Europe, the Middle East and Africa), and Anthropic profiles it in a customer case study for the Claude Platform. Its product takes a description of an app written in plain language and turns it into production-grade software. The first description is only the starting point. A user then shapes the app through a back-and-forth conversation with Lovable, refining the result until it matches what they had in mind.